**The `breaker` setting**

`breaker` is the setting in `agentpolicy.yaml` through which the reviewer of the openshell-policy reference (anthropics/claude-quickstarts) stops a session by itself, using the same path as `agentpolicy stop`. It has two triggers. One is `max_rejections`, the number of rejected network-rule proposals, 3 by default, counted from when the session was last resumed. The other is `stop_on`, a set of decision codes whose first appearance stops the session; the default is `suspicious`, the code of the Claude reviewer agent. When proposals are turned off, each proposal counts as a rejection, so a persistent agent is stopped at its third.